A doctoral candidate opens a journal alert and finds that another group has published the result he was chasing. His first message to his adviser says that this sets him back and ruins the timeline.

The Adversity Response Planning skill in Anthropic's Bio-Research plugin addresses this reaction under the heading of the crisis mindset, the attitude a researcher takes toward a setback. It labels one attitude wrong: "This is a disaster that delays me". It labels another right: "This is the crisis I've been waiting for—don't waste it". The reasoning is that, in the skill's view, crises are inevitable, and they force deep thinking about alternatives and often lead to better projects than the original plan. For the candidate, not wasting the crisis means asking how a response could improve the project and what skill it would build.